`new AnthropicFoundry({ azureADTokenProvider, resource })` creates a client that uses Azure AD (Microsoft Entra) authentication, with no `apiKey` passed. The class comes from `@anthropic-ai/foundry-sdk`, the TypeScript SDK for Claude on Microsoft Azure AI Foundry. The token provider is built beforehand from a `DefaultAzureCredential` and the scope `https://ai.azure.com/.default`.

```ts
import { AnthropicFoundry } from '@anthropic-ai/foundry-sdk';
import { getBearerTokenProvider, DefaultAzureCredential } from '@azure/identity';

const credential = new DefaultAzureCredential();
const scope = 'https://ai.azure.com/.default';
const azureADTokenProvider = getBearerTokenProvider(credential, scope);

const client = new AnthropicFoundry({
  azureADTokenProvider,
  resource: 'example-resource',
});
```